**`ramp_limit_exceeded` (Claude Messages API error code)**

`ramp_limit_exceeded` is the error code that the Claude Messages API uses to mark a 429 `rate_limit_error` caused by a ramp limit, which is a cap on how fast an organization's token usage on a model can grow. The value appears in the field `error.details.error_code`. Anthropic notes that this error can follow a sharp jump in traffic, even when the organization is under its rate limits.

```
Status: 429
Error:  rate_limit_error
Field:  error.details.error_code
Value:  ramp_limit_exceeded
```